**Sign in with your organization**

**Sign in with your organization** is the option that a user chooses in Claude Desktop when moving from Claude for Government Web. It is the second of three user steps. First, the user installs Claude Desktop or receives it. After signing in, the user can run the Claude for Government Web import to copy their own conversations and projects, and that last step is optional.